**Glossary: terms for delegating work between Claude models**

**Multiagent orchestration.** The Claude Managed Agents feature used to build an orchestrator. You configure one orchestrator agent and the subagents it is able to call, each with a model of its own.

**Orchestrator.** The frontier model that runs the loop and fans subtasks out to lower-cost worker models.

**Part.** One piece of a job too large for a single context window. Each part goes to one session or one subagent. On Anthropic's internal defect-search benchmark, Claude Opus 5.5 with Claude Sonnet 5.5 subagents came in about a third cheaper than one Claude Opus 5.5 session per part at its default effort, with about the same score.

**Dependent chain.** Work in which each step relies on the one before it. It suits an orchestrator poorly, as does work that fits in one context without a long cost tail. In every such case measured on earlier models (the harder BrowseComp set and DeepWideSearch), the orchestrator's model running alone at lower effort came out ahead. Delegation led in only two situations: routine work with a long cost tail, and work larger than one context window.

**Lower-effort comparison.** The first check for Claude Haiku 5.5 subagents on coding tasks. On an internal coding benchmark on Claude Managed Agents, adding them to Claude Opus 5.5 at `medium` effort, with a short delegation prompt, reduced cost per attempt by 32% and the pass rate by about 4 percentage points (95% interval 1.3 to 7.1). A blend of `low` and `medium` effort without subagents would land in about the same place at that cost, which made the subagents an alternative to lowering effort and not an improvement on it.